**The read-only `role_ids` field of `RBACGroup`**

`role_ids` is the field of the Claude API's `RBACGroup` object that lists the IDs of the RBAC Roles attached to the group. On the RBAC Groups API, which is available to Claude Enterprise organizations only, this field is read-only: role attachment is managed in the admin settings, and the API cannot attach a role to a group.

```json
{
  "role_ids": [
    "rbac_role_016J8xVtKpDq3Wy9ZmN2hR4s"
  ]
}
```